To give a support agent the Zoom agent portal inside a web page, a Zoom Cobrowse SDK integration needs a token first and a URL second. The token comes from a POST to the developer's own token service with `role: 2` (the agent role), `userId` and `userName` in the body. The URL is the portal address with that token as `access_token`, assigned to an iframe's `src`. This iframe approach is the agent-side integration shown in the zoom-cobrowse-sdk skill of the partner-built Zoom plugin in anthropics/knowledge-work-plugins on GitHub.

```javascript
iframe.src = `https://us01-zcb.zoom.us/sdkapi/zcb/frame-templates/desk?access_token=${token}`;
```